`cannot_remove_last_rbac_role` guards the last admin of a Claude Console organization. The Admin API returns it, with a 400 status and in `error.details.error_code`, when a request would leave the organization without an admin, whether by removing the only admin or by taking away that person's role. The remedy is a matter of order: make someone else an admin first, using a credential that can manage admins, and then repeat the removal or role change.